The Compliance API's Security posture response can trail very recent edits. Although `GET /v1/compliance/organizations/{organization_id}/security_posture` evaluates every control when it is called, a change from the last few minutes might not show in what comes back. If a setting that was just updated still appears with its previous `current_value`, this short delay is a possible cause, and a later call runs a new evaluation.